`KeyError: 'stdout'` appears in a market researcher's pipeline, but only on runs where Claude's Python script looked things up online. Runs that do pure arithmetic log their printed output without trouble.

This is expected behavior in the beta Claude Messages API. When Python code that Claude ran with the code execution tool called the web search tool, the API returns an `encrypted_code_execution_result` block in place of `code_execution_result`. Standard output is in encrypted form there, so the block has `encrypted_stdout` instead of `stdout`. It still has `stderr`, `return_code` and a `content` array of `code_execution_output` blocks, each with a `file_id`. The pipeline should check the inner `type` before reading `stdout`. In Python, with `block` as the parsed `code_execution_tool_result`:

```python
c = block["content"]
if c["type"] == "encrypted_code_execution_result":
    print(c["return_code"], c["stderr"])
    print([o["file_id"] for o in c["content"]])
elif c["type"] == "code_execution_result":
    print(c["stdout"])
```